**Design note: choosing a default model for a multi-cloud browser agent**

**Context.** A team ships a TypeScript agent built on the browser toolset, one of the two SDK toolsets (browser and computer use) that connect Claude to a browser or desktop through the developer's own driver. Customers run it on the Claude API, Amazon Bedrock, Claude Platform on AWS, Google Cloud, and both Microsoft Foundry hosting options. The team wants one default model.

**Constraint on the API.** The agent calls the Messages API, where the toolsets are in beta. Building it on Managed Agents was ruled out because these toolsets aren't offered there.

**Constraint on the model.** Each platform supports its own selection of models. The overlap across all of them is six models: Claude Haiku 5.5, Sonnet 5, Sonnet 5.5, Opus 4.8, Opus 5, and Opus 5.5. Claude Sonnet 5.6 narrowly misses that group because Bedrock omits it.

**Decision.** The default is Claude Sonnet 5.5, with overrides validated against a list for each platform.

**Example override list.** Claude Platform on AWS accepts the six shared models plus five more: Claude Fable 5.2, Fable 5.1, Fable 5, Opus 5.6, and Sonnet 5.6. That makes eleven in total. A customer on that platform who asks for Claude Mythos 5.1 gets a validation error from the team's configuration check, because no Mythos version is listed for the toolsets on Claude Platform on AWS.